`forceLoginOrgUUID` is a Chrome enterprise policy that admins deploy for Claude in Chrome, the browser extension that lets Claude read, click, and navigate websites on a user's behalf. Deploying the policy limits which organization the extension can be used with. It is one of the ways Claude in Chrome fits into the existing controls of a Team or Enterprise organization.